After a webinar, a demand generation manager has a set of people who need follow-up. Some should get automated outreach, some deserve a phone call, and the rest belong in the company's customer database. Last time a few slipped through unnoticed, so she wants to confirm what happened to each person.

The Common Room connector for Claude handles both the handoff and the confirmation. Its listing in the Claude marketplace says users can "Enroll contacts in sequences or campaigns, add them to call lists, or export them to your CRM, then check the result for every contact." A CRM is a customer relationship management system. She could ask Claude to enroll one group in a sequence, add another to a call list and export the third to her CRM. Then she asks for the result for every contact, which addresses her worry about missed people.